**Q: With the `ant` CLI, how do I send more than one message? My shell quoting gets ugly fast.**

A: A single message to the Claude Messages API looks like this:

```bash
ant messages create \
  --model claude-opus-5-6 \
  --max-tokens 1024 \
  --message '{"role": "user", "content": "Hello, Claude"}'
```

For several messages, you can repeat `--message`, once per message. To avoid the quoting, skip the flags and pass the request body as YAML on standard input. A heredoc works well:

```bash
ant messages create <<'YAML'
model: claude-opus-5-6
max_tokens: 1024
messages:
  - role: user
    content: Hello, Claude
  - role: assistant
    content: Hello!
  - role: user
    content: Can you describe LLMs to me?
YAML
```

Watch the spelling difference between the two forms: the flag is `--max-tokens` with a hyphen, while the YAML key is `max_tokens` with an underscore.